**Nightly and hotfix jobs collided. Which version belongs to which?**

*Our nightly job's upload to the Claude Platform Plugins API failed while a hotfix job was publishing the same plugin with the same credentials. A new version exists and `created_by` shows our key. Whose is it?*

`created_by` can't settle that, because both jobs share one `api_key_id`. It falls short in the same way when you don't know your key's ID, for instance with no earlier upload to read it from. In both cases, also compare the version's `release_notes` with the value that the nightly job uploaded. This only separates the runs if each build has its own value. Should `release_notes` be `null`, or the comparison remain unclear, the nightly job should treat the version as not its own.